Opening a file for a client who is buying subscription software, an outside counsel is unsure how to label the work and how much background to write. The `matter.md` template in the commercial-legal plugin's matter-workspace skill (repository anthropics/claude-for-legal) settles both points. `matter.md` is the summary file kept for each matter.

For "Matter type", the template lists seven choices: vendor MSA, customer agreement, NDA, SaaS subscription, amendment, renewal or other. The chosen type is accompanied by a one-line rationale, so he would pick SaaS subscription and say briefly why.

For "Key facts", the template asks for 2–5 sentences. They should say what the matter is about, who the stakeholders are, what is at stake, and what makes this matter different from the default playbook, meaning the practice's standard contract positions.